**The tools cache breakpoint in the Claude Messages API**

The tools cache is created by a single `cache_control` marker on the last entry of the `tools` array. That marker caches every tool definition in the array as one prefix, so the earlier tools need none of their own. In the array below, both `lookup_order` and `track_parcel` are cached.

```json
"tools": [
  {
    "name": "lookup_order",
    "description": "Find an order by ID",
    "input_schema": {
      "type": "object",
      "properties": {"order_id": {"type": "string"}},
      "required": ["order_id"]
    }
  },
  {
    "name": "track_parcel",
    "description": "Get the status of a parcel",
    "input_schema": {
      "type": "object",
      "properties": {"parcel_id": {"type": "string"}},
      "required": ["parcel_id"]
    },
    "cache_control": {"type": "ephemeral"}
  }
]
```